Vulnerability checking and modernization suggestions for Go code appear next to static code analysis in one Claude Code plugin's list of key features. The same list includes comprehensive autocompletion and two ways of navigating code, jump-to-definition and find references. These six features belong to Go LSP (gopls), which integrates gopls, Go's official language server.